Marta, a field geologist, updated Claude Desktop at the office and then left for a site with no internet. That evening an add-on written in Python, which had worked for weeks, refused to start.

The add-on was a Python desktop extension. Claude Desktop v7.37095.0 (2026-11-24) changed Python desktop extensions to keep their packages and downloaded Python in Claude's data folder. Because of that, the app downloaded these files again after the update, even for extensions that were already in use.

A computer that can't reach a package index or Python downloads can fail to install, reinstall or start such an extension until it reaches them. Marta needed to connect the laptop to a network that reaches both, so that the app could download the packages and Python again.